**Briefing: How Valuation Results Reach the Charts in Initiating Coverage**

**Context.** Initiating-coverage is a skill in the equity-research plugin of Anthropic's `anthropics/financial-services` repository. Task 3 produces the valuation and Task 4 turns results into charts. Task 4 must not start until Tasks 1, 2 and 3 are complete.

**Where valuation charts fit.** Step 3 of Task 4, titled "Create Mandatory Charts," gives Python code for chart_03 (stacked area of revenue by product), chart_04 (stacked bars of revenue by geography) and chart_28 (the DCF sensitivity heatmap), among the mandatory set. DCF stands for discounted cash flow.

**Ranges for the football field.** A football field chart draws each valuation method's low-to-high range as a horizontal bar. Task 4 extracts those ranges from Task 3 into parallel lists, with a current price and a target price. These figures are sample data:

```python
valuation_methods = ['DCF Analysis', 'Trading Comps\n(NTM)', 'Precedent\nTransactions']
valuation_low = [48, 45, 52]
valuation_high = [62, 57, 66]
current_price = 50
target_price = 55
```

**Matrix for the heatmap.** Prices per share go into a pandas DataFrame whose rows are WACC (weighted average cost of capital) values and whose columns are terminal growth rates. On the 8x6 figure, WACC therefore runs along the y-axis and growth along the x-axis.

**Rendering.** Seaborn's `sns.heatmap` takes `annot=True, fmt='d', cmap='RdYlGn'`, which writes an integer price in every cell and shades it from red through yellow to green. White lines of width 0.5 divide the cells, and the color bar is labeled "Price per Share ($)". The arguments `vmin` and `vmax` pin the color range, at 35 and 95 for the sample matrix, and `plt.yticks(rotation=0)` keeps row labels level.

**Output.** "Figure 28 - DCF Sensitivity Analysis ($/share)" is saved as `chart_28_dcf_sensitivity_heatmap.png`.